InvokeModel or Converse? On Amazon Bedrock (`bedrock-runtime`), an application that wants Claude to search a tool catalog and load definitions as needed must pick InvokeModel, since Converse lacks support. The same capability is also offered on Microsoft Foundry, on Claude Models on Google Cloud in its Google managed and Anthropic managed versions, on Amazon Bedrock, on Claude Platform on AWS, and on the Claude API itself. The feature in question is the tool search tool.